**Am I right that the Zoom plugin's `/setup-zoom-oauth` skill is only for when authentication is already broken?**

No, it is also meant for planning. This skill, part of the partner-built Zoom plugin for Claude in Anthropic's knowledge-work-plugins repository, names two occasions for its use. One is when authentication is the blocker. The other is when auth choices will shape the entire Zoom integration, which can be the case before anything has failed.

The scope reflects both occasions and covers five areas: app type selection, OAuth grant selection, scope planning, token exchange and refresh, and auth debugging together with environment assumptions. Debugging is one item among the five. The other four concern deciding how the Zoom app authenticates and how it obtains and renews its tokens.